Dmitri, a paralegal, has Claude sort case files and used to clear its permission requests by tapping Enter or a number key. After an update at his firm, which deploys Claude Desktop with a third-party provider, those keys stopped answering the requests.

The requests are Cowork approval cards, and their shortcuts changed. For third-party deployments, Claude Desktop v18.35363.2 (2026-12-04) set new keys on most approval cards in Cowork. Ctrl+Enter allows the action once, or Cmd+Enter on macOS. Esc declines it. Enter by itself and the number keys are no longer shortcuts on those cards. Dmitri uses a Windows PC, so he presses Ctrl+Enter to allow once and Esc to decline. The change covered most Cowork approval cards rather than all of them.